**We watch the Compliance API Activity Feed for `claude_plugin_created` to spot new plugins in our Claude Enterprise organization. That covers everything, yes?**

It misses plugins that arrive through Git. `claude_plugin_created` fires when an upload creates a plugin, whether through the Plugins API or in claude.ai, or when a request to publish is accepted. A plugin created by a Git synchronization emits only `claude_plugin_version_created`.

That second event fires whenever a version is stored. For versions stored by a Git synchronization, the feed attributes the event to a `system_actor`. To notice new plugins from Git marketplaces, listen for `claude_plugin_version_created` too, and expect the system actor on those events.